**Q: A colleague told me the 5.5 models (Opus, Sonnet and Haiku) all landed in the Anthropic Python SDK together. Is that right?**

No, they arrived in three separate releases:

- Version 1.8.0 (2026-09-22) added `claude-opus-5-5`, along with inline tool definitions and tool-list pinning for MCP (Model Context Protocol). That release entry was marked beta.
- Version 1.9.0 (2026-09-28) added `claude-sonnet-5-5`.
- Version 1.12.0 (2026-10-07) added `claude-haiku-5-5`, along with typed tool calls for the computer and browser toolsets.

Opus came first and Haiku last, so 1.12.0 is the first Python SDK version released after all three model IDs had been added.